Channel mix, budget allocation and targeting strategy come up for strategic review once a quarter. Updating forecasts and finding new optimization opportunities happen more often, each month, alongside a full performance review. This split between monthly and quarterly marketing work is what the performance-report skill recommends in Anthropic's Marketing plugin, above its daily, weekly and bi-weekly tasks.